Odile founded a small consultancy and has never linked her calendar to Claude. She still wants a prep briefing for this week's client calls and wonders whether she has to set up a connection first.

She doesn't. The weekly-brief command in the partner-built Common Room plugin, part of Anthropic's knowledge-work-plugins GitHub repository, normally reads meetings through a calendar connector, written `~~calendar` in the command. It also includes a fallback:

```
If no ~~calendar connector is available, ask the user to list their external calls (company name, date, attendees).
```

When Odile runs the command without a calendar connector, Claude is instructed to ask her for the calls. For each one she gives three details: the company name, the date and the attendees. The later steps, researching each meeting and compiling the briefing, then work from her list.